Handling 429 Too Many Requests from the Compliance API takes two actions and one restraint. Read the number of seconds in `retry-after` and wait that long, then retry the request. Do not advance the pagination cursor, the value that marks the client's position in a multi-page read. A 429 is retryable, provided that the wait comes first.